**To get more results when listing files on the Claude API, do I send `page=2`?**

No, `page` takes a cursor, not a page number. Each response from the Files API list endpoint includes a `next_page` value. Send that value back as the `page` parameter on your next list request, and you get the following batch of files. That response has its own `next_page`, which you use the same way to continue.

With an SDK, you needn't manage cursors by hand. A call such as `client.files.list()` in Python returns the first page, and the SDK provides auto-pagination helpers for moving through the rest. Page size is a separate setting, controlled by `limit` (20 by default, 1,000 at most).